**Porting guide: what happens to Claude geo settings when you change platforms**

An application built on the first-party Claude API may rely on two data residency settings: inference geo (where the model runs, set with `inference_geo` on Claude 4.6 and later models) and workspace geo (where data rests and endpoint processing occurs). On that API, `"us"` inference costs 1.1x the standard rate and `"global"` costs the standard rate. Each destination keeps a different share of this setup.

**Moving to Claude Platform on AWS.** The parameter and its pricing come along unchanged. Workspace geo is not configurable here, and Claude Managed Agents sessions run with an effective workspace geo of `"us"`.

**Moving to Claude Models on Google Cloud (Anthropic managed).** The parameter and the 1.1x pricing apply here too. Workspace geo can't be configured: all workspaces use `"us"`, and the Claude Console shows no **Workspace geo** field. The workspace's inference geo settings are read-only with a `"global"` default, so US-only inference requires `inference_geo: "us"` on each request.

**Moving to Claude in Microsoft Foundry.** Drop `inference_geo`, which is not applicable. Deployments hosted on Azure can use the US Data Zone Standard deployment type to keep inference within the United States. Budget for the same 1.1x multiplier that US-only inference carries on the Claude API.

**Moving to Amazon Bedrock or Claude Models on Google Cloud (Google managed).** The endpoint URL or inference profile determines the region, so `inference_geo` is not applicable. These partner-operated platforms have their own regional pricing, and Anthropic's 1.1x rule doesn't cover them. The two Google Cloud offerings therefore price regional inference differently despite their similar names.